**Q: We use Claude only through our cloud provider. Is that account enough to add Claude as a sign-in option for our MCP connector?**

It isn't. Offering signing in with Claude, which is in beta, requires a Claude Platform account. Specifically, you need a Claude Console organization on the Claude API, and you must hold the Admin role in it. Developers who use Claude only through a cloud platform have to create a separate organization. The Claude Console is at https://platform.claude.com.

That organization is where you create the OAuth app that the sign-in option runs on. If your company already has a Claude Console organization on the Claude API, check that your role there is Admin before you start.